Lena administers workplace tools for a company with several business units, one of which needs its own Claude settings. Her first idea is to set that unit up entirely apart from everyone else.

Claude Enterprise can isolate those settings with a group instead. Pluto, the example company in Claude Academy's Claude Enterprise course, runs one organization, with groups aligned with the org chart, a cross-unit Engineering group and a dedicated payments-eng group. The single organization keeps all five of Pluto's units in one rollout and one usage pool. The payments-eng group isolates the settings of its regulated function, Payments & Trust, without a second organization.

Lena sketches the same shape: one organization, groups that follow her org chart, and a dedicated group for the unit. She confirms it carefully, because the number of organizations and the group mapping are both hard to undo.